Wrapping the call in an exception handler seemed enough to the developer of a parking-garage help bot. His plan was to get paged whenever the Claude API stopped reusing the bot's long instructions. The pager has stayed quiet, yet the monthly bill has risen.

No exception will ever arrive for this. When prompt caching stops working, the Claude API raises no error: requests keep succeeding, and only the cost goes up. The `usage` fields on the response are the sole ground truth for whether caching is effective. `cache_read_input_tokens` shows tokens served from cache, `cache_creation_input_tokens` shows tokens written to it, and `input_tokens` shows tokens processed at full price.

The alert belongs on those numbers. In Python he reads `response.usage.cache_read_input_tokens` after each successful call and flags cases where it stays at zero across repeated requests with identical prefixes.